Restricting a Claude Managed Agents (beta) lead to its listed roster takes two entries, not one. A lead agent hands out work through direct subagent spawns and through workflow runs, and each route has its own block in the `multiagent` argument of the Python SDK call `client.beta.agents.create`. Each block carries its own switch for agents that are not on the list, so `"inline_agents": {"type": "disabled"}` goes under `subagents` and again under `workflows`. Here `test_writer` and `reviewer` already exist:

```python
multiagent={
    "type": "multiagent_20261001",
    "subagents": {"type": "enabled",
                  "predefined_agents": [reviewer.id, test_writer.id],
                  "inline_agents": {"type": "disabled"}},
    "workflows": {"type": "enabled",
                  "predefined_agents": [reviewer.id],
                  "inline_agents": {"type": "disabled"}},
},
```